**Q: Every Claude Managed Agents session gets a fresh container, so I figured sessions are throwaway and leave nothing behind. Did I get that wrong?**

Yes, because the sandbox and the session are two different things. In Claude Managed Agents (beta), each session on a `type: cloud` environment does get its own isolated sandbox, and sessions don't share filesystem state. The session itself, though, is a stateful resource, and its transcript is kept until you delete it. Removing transcripts is an action that you take yourself. This statefulness is part of the product's data-handling terms: Managed Agents is not eligible for zero data retention (ZDR), except for self-hosted Managed Agents under Legacy ZDR.